Drafting sessions in a screenplay workshop app run to hundreds of exchanges. The app calls `claude-fable-5-1` today, and its developer is also trying `claude-mythos-preview`. Before changing the code to send only each writer's newest note, she checks that both models can do it.

They can. Message threads, a beta feature of the Claude Messages API, keep a conversation on the server for a short time so that later requests carry only new messages. Three Fable models support them: `claude-fable-5-2`, `claude-fable-5-1` and `claude-fable-5`. Four Mythos models do as well: `claude-mythos-5-2`, `claude-mythos-5-1`, `claude-mythos-5` and `claude-mythos-preview`.

To use a thread with any of these, the app sends the `message-threads-2026-08-12` beta header on every request, opens with `"thread": {"type": "create"}`, and continues by passing the latest response `id` as `previous_message_id`.